**Our update wrapper for Claude Tag domain entries sends the bare minimum. Someone wants to reuse it to reopen a host we blocked earlier. Is that the same kind of edit?**

It's a bigger one. A domain entry in a Claude Tag Bundle has an action, `allow` or `block`, and `match` fields that say which requests it applies to. In the Claude Tag API (beta, Claude Enterprise organizations only), adjusting the match can be minimal: you send the changed field, such as `match.methods`, and omitted fields keep their values. Moving an entry from block to allow requires more fields in the update request, and the same is true going from allow to block. Check the Claude Tag domain fields and rules reference for the required fields before extending the wrapper.